**Q: I'm new to MCP. My server hands out IDs for browser contexts. Do I have to give the model a way to close them, and what happens if it forgets which ones it opened?**

Neither tool is required, but SEP-2567 (created 2026-03-11) suggests both. The IDs you describe are state handles: identifiers that a creation tool returns and later calls pass back. A `destroy_*(handle)` tool lets the model release resources when it has finished with them. A `list_*()` tool covers your second worry, because it lets a model recover after losing track of what it created. The `*` stands for your object's name. These suggestions belong to the SEP's non-normative guidance for Model Context Protocol servers, so a server that omits them breaks no protocol rule.